Before forking a Ruby process that talks to the Claude API, check whether any HTTP request is still in flight. A fork is safe for the client only when none is. Threads come with no such restriction, since the same object is threadsafe. The object with this pair of properties, safe across threads and conditionally safe across forks, is `Anthropic::Client` in the Anthropic Ruby SDK.